**Reviewer's questions for a draft from the brief-section-drafter skill**

A partner editing output from the brief-section-drafter skill, in the litigation-legal plugin of Anthropic's claude-for-legal repository, can test the draft against the skill's own standards.

**Did the matter go through intake?**
Intake, run with `/litigation-legal:matter-intake`, is what performs the conflicts check, creates `matter.md` and `history.md`, and adds the `_log.yaml` row the skill reads. The skill says that work done without it lands in an unmanaged location and bypasses the firm's conflicts discipline.

**Was every citation examined?**
The skill demands an exhaustive check in two passes. An extraction pass lists all cases, statutes, regulations, record cites and secondary authority and reports "Found [N] citations." A checking pass then tests each one, with no sampling.

**What should the closing report contain?**
It states how many citations were checked out of the total. It then counts those that could not be retrieved and need manual verification, those confirmed, those flagged as potential miscitations, and those flagged as misgrounded, meaning the cite exists but does not support the proposition.

**Does the draft read like the firm's work?**
The citation format should be an exact match to Bluebook, ALWD or local style, with signals, pincites and parentheticals confirmed against the local rule. Structure follows firm practice, for example CRAC or headings that argue. Tone, aggressive or measured, matches the seed brief, and length complies with the local rule or standing order.

**Why does the draft call out weak points?**
The skill reasons that asserting a weak argument without a flag costs the lawyer credibility with the tribunal. It also raises a candor problem under MR 3.1, which requires a basis in law and fact. The skill's aim is a lawyer made smarter by the draft, not one made confident about a bad position.